A platform engineer at a logistics company is about to put software into the Kubernetes cluster so that Claude Enterprise users can reach an internal shipment-tracking MCP server. She wants to see exactly what will be created before anything runs.

The MCP tunnel stack for Claude Enterprise ships as a Helm chart, and it can be rendered to a file for review before installation. From the directory holding her `values.yaml`, she runs `helm template` with the chart version and digest that she already verified:

```bash
helm template mcp-tunnel \
  oci://us-docker.pkg.dev/anthropic-public-registry/charts/tunnel:<chart-version>@<chart-digest> \
  -n mcp-tunnel \
  -f values.yaml > rendered.yaml
```

The resulting `rendered.yaml` contains the manifests for her to read. The chart is a reference deployment, and adapting it to her organization's security requirements is her responsibility.